`onMixedAudioRawDataReceived` and `onOneWayAudioRawDataReceived` are the two raw audio callbacks that the Zoom plugin's Video SDK Linux guide shows on `IZoomVideoSDKDelegate`, the main event delegate of the Zoom Video SDK. The first delivers mixed audio as an `AudioRawData*`. The second delivers per-user audio, passing an `IZoomVideoSDKUser*` alongside the `AudioRawData*`.

```cpp
virtual void onMixedAudioRawDataReceived(AudioRawData* data_) override { /* Mixed audio data */ }
virtual void onOneWayAudioRawDataReceived(AudioRawData* data_, IZoomVideoSDKUser* pUser) override { /* Per-user audio */ }
```